**Q: I was in the middle of a task in Claude Code's auto mode when a message popped up about classifier charges and my session not being eligible. Everything froze. Did my command run? What happens if I hit Enter?**

Your command hasn't run yet. When that notice appears at the Claude Code prompt, Claude Code pauses the action it was about to check and waits for your answer.

Pressing **Enter** continues. The paused action and the rest of the session are then checked through Claude Code's own classifier requests, since the server's checks aren't reaching your session. Those requests are billed as token usage as before, unless the API has stopped accepting them.